No Social Studies standards exist under the `Multi-State` jurisdiction of the Learning Commons Knowledge Graph, so a lookup in that subject has to name a specific U.S. state. For that reason, Anthropic's `k12-lesson-differentiation` skill marks the state as required and directs Claude to include these two arguments in the lookup:

```
academicSubject="Social Studies"
jurisdiction="<state>"
```

If the teacher's original lesson mentions a standard code, Claude is to note it, because the resolution step uses that code as its search term whenever one is present. The tool that receives these arguments and returns the standard is `find_standard_statement`.